Tool version support for Claude's computer use tool varies by model. Claude Opus 4.7, Claude Opus 4.6, Claude Sonnet 4.6 and Claude Opus 4.5 support computer use only through `computer_20251124`, and that version requires a beta header. Other models go the opposite way: some, including Claude Opus 5.5 on the Claude API, accept only the `computer_toolset_20260801` toolset and answer earlier versions with a 400 error.